**Files in uploads/ that I never attached**

*Poking around a session folder for Claude Desktop on 3P, I found text in `uploads/` that I'm certain I never attached. It looks like something long that I pasted into the message box. Why is it there?*

The app put it there. In Claude Desktop on third-party (3P) version 20.12914.0 or later, the `uploads/` folder in a session's working directory holds a copy of each long text that you paste into a message, alongside the copies or hard links of attached files. This applies in tasks, and in chats where Claude can run commands. For a Chat conversation, deleting its session state file and its working directory removes the pasted text copies along with the transcript and other files.